**Q: I see a file called concept-map.md in the Playground plugin. What kind of job is it for?**

It is one of the templates of the playground skill, which ships in the Playground plugin in Anthropic's GitHub repository anthropics/claude-plugins-official. A playground is a self-contained HTML file in which a user explores something visually and then copies a generated prompt back into Claude. The concept-map template applies when the playground is about learning, exploration or mapping relationships. It names four such uses: concept maps, knowledge gap identification, scope mapping, and task decomposition with dependencies. A request to lay out sub-tasks and show which ones depend on others therefore belongs to this template, just as a request to find the gaps in your understanding of a subject does.